A product marketer needs a competitor overview built from a folder of notes and saved articles. Her instinct is to type one request, walk away, and forward whatever comes back to her director. She wonders what her own part should be once the job is handed over.

Claude Cowork handles multi-step work like this, and delegating a task end to end in Cowork involves four actions from her:

1. Write the prompt that describes the overview she wants.
2. Answer the clarifying questions that Claude asks.
3. Steer mid-task, for example by telling Claude to drop a company that has left the market.
4. Review the deliverable before it goes to the director.

Claude plans and executes the work itself. The marketer's involvement runs from the first prompt through the final review.